**A plugin that pulled commands from outside its own folder used to work in Claude Code. Now I get "path escapes plugin directory." Which versions tightened this?**

Two versions matter.

Before v2.1.251, a `commands` path declared in a marketplace entry was loaded even if it pointed outside the plugin directory.

Before v2.1.257, the check on paths that a plugin declares considered only how the path was spelled. It did not look at where a symlink led.

Newer builds reject both a path that points outside as written, such as `../shared-utils`, and a symlink leading outside that the marketplace symlink rules don't allow. Claude Code drops the rejected path and still loads the remainder of the plugin.